# HIPAA configuration events in the Compliance API activity feed

The Compliance API lists a tenant's activities at `GET /v1/compliance/activities`, and each entry has a `type` that names what happened. Several types track an organization's HIPAA configuration. The four described here differ in which products they cover and in how the change came about.

Two of them concern the local mode of Claude Code and the local mode of Cowork. `org_hipaa_claude_code_cowork_restrictions_deferred` marks an organization for which the HIPAA configuration for those two products was left off at the time the configuration launched. It remains off until it is applied. The application itself is recorded as `org_hipaa_claude_code_cowork_restrictions_enabled`, and that entry has a `reason`: `"admin_opt_in"` if one of the organization's administrators applied the configuration, `"enabled_by_anthropic"` if Anthropic applied it for the organization, and `"unspecified"` as the third possible value.

A third type covers the unified HIPAA configuration. This is the extension of the HIPAA configuration to unified Claude, Claude Code cloud sessions and other cloud features. When it is enabled for an organization, the feed shows `org_hipaa_full_configuration_enabled`. The type name says "full" where the configuration's name says "unified", so a search for "unified" among the type strings will miss it.

The fourth type, `org_hipaa_self_serve_enabled`, describes a particular route to enablement. A primary owner accepted the Business Associate Agreement (BAA) and turned on the HIPAA configuration for the organization through the self-serve flow.

Claude Code therefore appears under two headings. Its local mode belongs to the `deferred` and `enabled` pair that it shares with Cowork, while its cloud sessions fall under the unified configuration and `org_hipaa_full_configuration_enabled`.